**Seven-day key rotation before December 15, 2026**

Replacing every API key at least once per 7 days is one condition for using keys under a Defense Access grant ahead of December 15, 2026. Each key must also belong to one person or one workload, live in a secrets manager or password manager, and never appear in source code. Anthropic can cap key lifetime at 7 days, and starting on that date it can disable API keys on the granted workspace. Anthropic's Cyber Verification Program labels this temporary allowance Interim API Keys.